**Creating, changing and deleting external keys from Rust (beta)**

Deleting an organization's external key with the Anthropic Rust SDK sends `DELETE /v1/organizations/external_keys/{external_key_id}` through `delete(ExternalKeyDeleteParams)` and resolves to `ExternalKeyDeleteResponse`. That per-key path also serves a `GET` from `retrieve(ExternalKeyRetrieveParams)` and a `POST` from `update(ExternalKeyUpdateParams)`. On the collection path `/v1/organizations/external_keys`, a `POST` from `create(ExternalKeyCreateParams)` adds a key and a `GET` from `list(ExternalKeyListParams)` yields `Page<BetaExternalKey>`. Creating, retrieving and updating each resolve to `BetaExternalKey`. The beta accessor for all of these is `client.beta().organization().external_keys()`.

```text
client.beta().organization().external_keys().delete(ExternalKeyDeleteParams)
    -> ExternalKeyDeleteResponse
```